The Amazon Q in Connect team needed a more sophisticated AI solution, one that could both assist customer service agents and serve customers directly, according to Anthropic's case study on the Claude-powered assistant. The case study explains that traditional AI works well for certain scenarios. More complex interactions, such as those involving language nuances and ambiguous questions, can benefit from more sophisticated AI capabilities.